**Worked example: a skills-only external entry in validate-plugins**

Suppose a pull request adds an external plugin to a Claude plugin marketplace that uses the validate-plugins action from anthropics/claude-plugins-community. The entry is explicitly marked `strict:false`, it is skills-only, and its repository ships no `plugin.json`.

The entry's `source` is first subject to the action's invariants, its numbered static rules. To satisfy I4, `source.url` or `source.repo` has to match `^https://[A-Za-z0-9./_-]+$` or be written as `owner/repo`. To satisfy I5, the external source needs a `sha` that is 40 characters of lowercase hex. I5 is among the codes that the `warn-invariants` input treats as WARN by default.

The entry is also described in the action's `changed-external` output, a JSON array of `{name, source, strict}` objects. Here `strict` is `false`, because the contributor set it explicitly. Had the field been absent or null, the action would have treated the entry as strict.

Step 30, external plugin validation, then clones the repository into an isolated temp directory and checks out the exact pinned SHA. Since there is no `plugin.json` and the entry is `strict:false`, the step does not fail for a missing manifest. It synthesizes a minimal one with the system tool `jq -n` and writes it into the isolated clone directory, without reading or running anything from the cloned repo to produce it.

Finally, step 30 runs `claude plugin validate`, a static manifest check and the only thing it runs on the clone. None of the repository's code is executed, and the clone directory is discarded after validation.